A startup's head of people, Lin, has just made a first hire in Seattle and asks what in the company's employment-law workflows will behave differently once that state is on record.

The `customize` skill of the employment-legal plugin, in Anthropic's anthropics/claude-for-legal repository, uses this very case as a worked example: adding Washington to the jurisdictional footprint, the list of places where employees work. The skill has Claude explain downstream effects before confirming a change, and its example gives these:

- `/wage-hour-qa` and `/termination-review` start applying WA rules.
- `/handbook-updates` prompts for a WA supplement.
- `/hiring-review` flags non-compete attempts in WA, which the example calls unenforceable.

Lin would run `/employment-legal:customize` and describe the addition. The plugin's README says every output is a draft for attorney review, not a legal conclusion.